**How can I tell Claude Managed Agents what "done" looks like and have something other than the agent check it?**

Define an outcome. In Claude Managed Agents, an outcome is a target result for a session, and it comes with a rubric, meaning the criteria for judging the work. A separate grader uses that rubric to check what the agent has produced, and the checking continues until the target is met.

As an example, the target might be a finished market report, with a rubric that asks for a summary and a comparison of three competitors. The grader, which is separate from the agent doing the work, checks the report against those criteria.